**Q: What files should I give Claude Cowork before asking for a design doc, and where does the output end up?**

Gather them into one working folder and point Claude at it. Include your RFC template, the one-pager or notes you have already written, related past RFCs, and the service's architecture diagram. A folder for a streaming migration might look like this:

```
RFCs / 0087-streaming-events
  rfc-template.md
  notes-streaming-migration.md
  current-pipeline-diagram.png
```

Claude reads its inputs from that folder, and the output goes back to the same place. There you will find the draft, the alternatives table and the diagram that Claude writes.